A help-desk assistant whose users write in languages other than English can be built on Claude Platform, since Claude works in many languages. English serves as the reference point for quality, and performance in other languages is strong relative to it. Among the platform's features, this capability is listed as multilingual support.